**When a PDF-only prototype meets other file formats**

Imagine a summarization tool, built on the Claude API, that was developed against a sample sublease agreement in PDF form. Once it is deployed, users may submit a Word document or a text file as well. PDF extraction alone doesn't cover those inputs. The team should work out which formats it expects to receive and confirm that each of them can be converted. That responsibility falls to the data extraction pipeline, the stage that readies documents for Claude to summarize.